**Choosing Bash, Python or Node.js for a Claude Code status line script**

Claude Code sends JSON session data to your status line script on stdin and shows what the script prints in a bar at the bottom of the interface. Its example scripts exist in Bash, Python and Node.js and display the same information, so the choice depends on which tools you have and which syntax you prefer.

**Choose Bash** if `jq` is available, since the Bash examples rely on it for parsing. You read stdin once and extract fields one at a time:

```bash
input=$(cat)
MODEL=$(echo "$input" | jq -r '.model.display_name')
PCT=$(echo "$input" | jq -r '.context_window.used_percentage // 0' | cut -d. -f1)
DIR=$(echo "$input" | jq -r '.workspace.current_dir')
```

**Choose Python** for one-step parsing: `data = json.load(sys.stdin)` reads and decodes the input, and `data['model']['display_name']` gives the model. String multiplication makes a usage bar short to write, with `filled = pct * 10 // 100` followed by `bar = '▓' * filled + '░' * (10 - filled)`.

**Choose Node.js** if you are comfortable with event-based input. Chunks are gathered by `process.stdin.on('data', chunk => input += chunk)`, and `JSON.parse(input)` belongs inside `process.stdin.on('end', ...)`.

Each language has an idiom for a null context percentage and another for the current folder name, which is the last path segment of `workspace.current_dir`:

| Language | Null-safe percentage | Folder name |
| - | - | - |
| Bash | `// 0` in the `jq` filter, then `cut -d. -f1` for a whole number | `${DIR##*/}` |
| Python | `int(data.get('context_window', {}).get('used_percentage', 0) or 0)` | `os.path.basename(data['workspace']['current_dir'])` |
| Node.js | optional chaining on `data.context_window?.used_percentage` with a fallback of `0` | `path.basename(data.workspace.current_dir)` |